**Decision guide: where should Claude Code work run?**

Several Claude Code features are built on the *session*: a conversation tied to your current directory, with an independent context window of its own and a transcript stored under `~/.claude/projects/`. The choice among them turns on where the work executes and what starts it.

| Your need | Feature | Where the work runs |
|---|---|---|
| Continue a local session from a phone or browser | Remote Control | Your machine |
| Run a prompt automatically in the cloud | Cloud scheduled task | A cloud session |
| Run a prompt automatically on your computer | Desktop scheduled task | Your machine, through the Desktop app |
| Repeat a prompt in the conversation you have open | Session-scoped scheduled task, such as `/loop` | Inside that open session |
| Steer many related tasks from one place | Projects (public beta) | A separate session per task |

**Choose Remote Control** when the session already exists locally and you are stepping away from the desk. You reach it through claude.ai, and only the interface is remote: files and code execution remain on your machine. A cloud session is a different thing, because it runs in a cloud sandbox.

**Choose a scheduled task** when a prompt should fire without you typing it, for example on a recurring interval or once at a set time. The three kinds differ in where they run, as the table shows.

**Choose Projects** when the work is a stream of related tasks. Claude coordinates them from one ongoing conversation and gives each task its own session, called a thread. Projects are in public beta.